**Planning question: my lead wants an estimate for moving our service to version 1 of the `anthropic` Python SDK. A major version usually means a redesign. Should I block out a whole sprint?**

The change is smaller than the version number suggests. Version 1.x of the `anthropic` Python SDK was deliberately kept a small step from the last 0.x release. No method was restructured, and you don't have to adopt any new coding pattern to upgrade.

Your estimate should cover three changes: long-deprecated API surface was removed, the HTTP layer switched from `httpx` to its maintained fork `httpx2`, and Python 3.10 became the minimum. Almost every edit that follows from these is mechanical, so the effort depends mostly on how many call sites touch the affected pieces.